At first, only new submissions to a crossword publisher's clue-checking tool failed. Ten minutes later, editors couldn't load old results either. The tool uses self-hosted Claude Managed Agents on Docker Compose, and Docker's disk is full.

That progression is expected. On a full disk, PostgreSQL can stop within minutes, and then reads fail along with writes. Recovery follows a fixed order:

1. Choose the volume of a session that you no longer need.
2. Stop that session's container, and the container of any session that's filling the disk.
3. Optionally, copy the volume's files to another disk.
4. Delete the volume. Its files are deleted permanently.
5. Restart the database and start the stack.
6. Keep the disk from filling again: interrupt the session if an agent's command caused the problem, then free more space.

The copy has to come before the deletion, and freeing space comes before the restart.